**Decision guide: credentials for a self-hosted Managed Agents worker**

In a self-hosted Claude Managed Agents environment (beta, header `managed-agents-2026-04-01`), your worker process claims work items from a queue and serves the matching sessions. Two credentials are involved, and they differ in purpose and handling.

| | Environment service key | Per-session secret |
|---|---|---|
| Name | `ANTHROPIC_ENVIRONMENT_KEY` | `secret` (`Secret` in C# and Go) |
| Tied to | One environment's work queue | One session, carried on a claimed work item |
| Use | Poll the queue, submit results to sessions | Used by the worker in place of the service key |
| Memory stores | Rejected by the endpoints | Required |
| Where it goes | A secrets manager | Only the sandbox serving that session |

**Does the session use a memory store?** Memory stores are hosted by Anthropic, and their endpoints refuse the service key. The work item's `secret` is the credential you need.

**Where may each value live?** Keep the service key out of environment files and sandbox images, and rotate it at once on suspected exposure. Keep the `secret` out of images and shared volumes, and never write it to a log.

**One environment or several?** In a shared environment, the key reaches every session in it. If untrusted code runs in your sandbox, consider a separate workspace and environment for each trust boundary, so that a given key reaches only that boundary's sessions, such as those of one user.

**Are you on a cloud platform?** There the worker authenticates with the platform's credentials instead of the service key. On Claude Models on Google Cloud (Anthropic managed), separate workspaces in one project do not limit the worker's reach, so use a separate project per untrusted workload.